**People keep telling me my Claude document Q&A project needs a "vector database." What is that, and where does it fit?**

A vector database is a specialized database optimized for storing, comparing and searching through long lists of numbers. Embeddings, the numerical representations of text, are exactly that kind of list.

In a retrieval-augmented generation (RAG) pipeline for Claude, it comes in at the third step. After the document has been chunked and each chunk has been embedded and normalized (scaled to a magnitude of 1.0), the normalized chunk embeddings are stored in the vector database. Later, when a user asks something, the application asks the database for the stored embedding closest to the query's embedding, and the matching chunk goes into the prompt for Claude.